An engineer at a property management firm sketches what her maintenance agent must do: use the standard built-in abilities, reach the ticketing server her team hosts, call a scheduling function in her own application, and keep notes. She wonders whether each needs a separate setting.

With Claude Managed Agents on Amazon Bedrock (beta), all four go in the `tools` array of the Create Agent request, `POST /anthropic/v1/agents`. The array accepts four kinds of entry:

- The built-in agent toolset enables or disables groups of built-in tools. `web_fetch` and `web_search` are not supported on Amazon Bedrock.
- An MCP toolset configures tools from an MCP server defined in `mcp_servers`.
- A custom tool is run by the API client rather than the agent.
- The memory toolset (`type: "memory_toolset_20261030"`) reads and writes the memory stores attached to the session.

Her ticketing server needs both an `mcp_servers` definition and an `mcp_toolset` entry, because unreferenced servers are rejected.